An organization without External Storage enabled can still see one part of a Workspace's inference data privacy settings when it uses the `anthropic_beta_workspace` data source of the Anthropic Terraform provider. The remaining nested attributes of `inference_data_privacy` carry a value only when the feature each one corresponds to is enabled. The nested attribute that is included regardless of External Storage is `safeguards_storage`.